Imagine that an agent's request ran server tools, was refused by Claude, and then had every retry with the credit token rejected with a 400. Resending with no token would execute those tools a second time, so recovery stops there and lets the final 400 propagate. The application decides what follows: it can show the cost or request confirmation before running the tools again. Under the Claude API's fallback credit beta (`fallback-credit-2026-07-01`), the signal for this case is any block of type `server_tool_use` or `mcp_tool_use` in the refused response's content.